The Data privacy page in the Claude Console (`platform.claude.com/data-controls/privacy`) is where eligible organizations enable HIPAA readiness for the Claude API directly. An organization admin reviews and executes Anthropic's standard business associate agreement (BAA) on that page. Organizations that require a negotiated BAA contact the Anthropic sales team. Anyone who can't open the page or find the option should ask an organization admin to enable HIPAA readiness.